**Q: Parseable output from `claude -p`? And can I watch progress live instead of waiting for the end?**

Claude Code's `--output-format` flag covers both needs in a scripted run. Use `json` when you want a single result object to parse:

```bash
claude -p "prompt" --output-format json
```

Use `stream-json` together with `--verbose` when you want events streamed as they happen:

```bash
claude -p "prompt" --output-format stream-json --verbose
```

The first form suits a script that only needs the final result. The second suits a job where you want to follow or process events while the run is still going.